A developer at an engineering firm runs Claude over a batch of circuit diagrams overnight. In the morning his Python job has died with a `TypeError`: one request to his crop function arrived without a coordinate.

Malformed tool calls are possible, for example when a turn is cut off in the middle of a call. The manual zoom loop in the Claude Cookbook catches the exception and returns it as a text tool result, so the model can correct itself instead of crashing the loop:

```python
try:
    result = handle_zoom(originals[image_index], views[image_index].size, **inputs)
except TypeError as e:
    result = [{"type": "text", "text": f"Error: invalid zoom arguments ({e})"}]
```

`handle_zoom` crops a region from the full-resolution original and magnifies it, `views` holds the resized copies sent to Claude, and `inputs` holds the call's arguments. The `result` becomes the `content` of a `tool_result` block in the next Messages API request.